# Dynamic workflows in Claude Managed Agents

Some jobs divide across several agents or consist of many pieces. Reviewing hundreds of documents is one case, cross-checking many sources is another, and repeating the same step over many items is a third. Claude Managed Agents offers dynamic workflows for any job that uses more than one agent.

Enabling them takes two additions to the agent config. The first is the `multiagent` setting (YAML notation):

```yaml
multiagent: {type: "multiagent_20261001", workflows: {type: "enabled"}}
```

The second is a line in the system prompt that says which kinds of tasks call for a workflow run. For a document reviewer, the line might name tasks that apply the same review to many documents.

Cost follows from the structure. Every agent in a run uses tokens, so a session with dynamic workflows needs a budget. A Managed Agents budget's amount is expressed in cents, so "500" is $5. Simple jobs should go without dynamic workflows, and so should agents whose cost must be kept down.

The model is a separate choice in the same config. `claude-opus-5-6` is the recommended default, and `claude-fable-5-2`, Claude Fable 5.2, is the option for the hardest long-horizon work.

Skills are chosen by what the job produces. A review that ends in a slide deck suggests the prebuilt `pptx` skill, and `xlsx`, `docx` and `pdf` are prebuilt for their own formats. Custom skills are attached by `skill_id`. One session can have as many as 500 skills, a limit shared between prebuilt and custom ones.